The ceiling of 100 file-sourced `document` content blocks at Claude Managed Agents session creation applies to the whole seed list, so spreading documents over several events does not raise it, and going past it returns 400. A second `user.define_outcome` event earns the same status, as does an outcome event sent without a `rubric`. Size is reported differently: a body exceeding 32 MB gets 413. These limits apply to a create request that uses `initial_events`.